**Q: Anything we have to do before using Claude for Law School Clinics on real client matters?**

Yes. The README of Anthropic's plugin sets four ethical and confidentiality preconditions, to be confirmed with the clinic's supervising attorney and the school's IT / ethics office:

1. The Claude account tier and its data retention and training policies.
2. Client consent and disclosure practices for AI-assisted work.
3. How privileged and confidential material will be handled.
4. Whether any practice areas involve heightened confidentiality.

The README says, "Do not skip this step." The setup command, `/legal-clinic:cold-start-interview`, captures these decisions as Part 0, before any other configuration.